Switching a board-game rules helper to another Claude model breaks its lookups. The tool definition is unchanged, yet the request is now refused before any search happens, with a message telling the developer to set a field on the tool.

The helper uses `web_search_20260209`. The `_20260209` web tool versions default to being called from inside a code execution container. On models that don't support programmatic tool calling, these versions require `allowed_callers: ["direct"]`, and the Claude API returns a validation error saying to set it when the field is missing. The corrected definition:

```json
{
  "type": "web_search_20260209",
  "name": "web_search",
  "allowed_callers": ["direct"]
}
```

With this setting, web search is restricted to direct calls, meaning Claude invokes it itself. The internal code execution step is bypassed, so dynamic filtering, the code-based filtering of search results, is off.